A webhook server that also runs a self-hosted Claude Managed Agents (beta) worker keeps ownership of its signals: the worker must not take them over, and the server's shutdown hook is where you cancel it. When the worker is its own process instead, your code supplies a signal handler that cancels it on SIGTERM and SIGINT. Both rules exist because the SDK's worker, `EnvironmentWorker`, installs no signal handlers itself.